**Two Cowork cards changed in v6.6395.0**

The Cowork card where Claude asks to delete a scheduled task changed in Claude Desktop v6.6395.0 (2026-11-17). It began to warn that sessions the task started may be removed too, and its Delete button needs a click instead of Enter. Website permission cards in Cowork changed in the same release. They show Deny first and the main Allow button last, so Deny is the first button that Tab reaches.